**Q: I ran `/wrap-up` on my managed agent and got no list of cleanup checks. I take it the silence is deliberate?**

It is. The `wrap-up` skill in anthropics/launch-your-agent tells Claude to keep its hygiene sweep (archiving sessions, checking dates and key handling) quiet by default and to fix silently what it can. It rules out "✅ all good" lists.

An item is mentioned only when it is materially relevant, meaning the founder must act or it changes how they use their Claude Managed Agent. The skill gives two examples of the founder needing to act: an API key that touched chat, which should be rotated, and a literal date that Claude cannot patch without the founder's say-so.